**When the conversation can't settle which customer is meant**

Priya maintains a Model Context Protocol (MCP) server for her company's sales database. A rep tells the assistant, "Update Jordan Lee's address to 14 Mill Road," and the server finds two Jordan Lees. Her current code fails, and the rep has to start over.

The two inputs need different mechanisms. The name and the new address are already in the conversation, so the model can supply them as tool parameters. The choice between two matching customers has to come from the user while the server processes the request, and that calls for elicitation, the MCP client feature that lets a server ask the user for information mid-request. Confirming a deletion is another such case.

Under protocol version `2026-07-28`, Priya's server answers the `tools/call` with an `InputRequiredResult` carrying an `elicitation/create` request. The client collects the rep's choice and retries the call.